**Design note: tracking vault lifecycle with webhooks**

Our service keeps one Claude Managed Agents vault (beta) per end user. Each vault holds that user's credentials for third-party services. To keep our records current, we subscribe to vault and credential webhooks. The five events we handle are a subset of the platform's full webhook list.

| Event | Our handling |
| --- | --- |
| `vault.archived` | Mark the user's vault as archived. |
| `vault.deleted` | Remove the vault record. |
| `vault_credential.archived` | Mark that credential as archived. |
| `vault_credential.deleted` | Remove the credential record. |
| `vault_credential.refresh_failed` | Start diagnosis of the `mcp_oauth` credential. |

**Cascades.** Vault-level operations produce credential-level events too. Archiving a vault with three credentials yields `vault.archived` and a `vault_credential.archived` event for each of the three. Deleting a vault yields `vault.deleted` and a `vault_credential.deleted` event per credential. A credential event can therefore stem from a direct operation or from the parent vault, and our handlers must not assume the former.

**Running sessions.** We build no restart logic. Credentials are re-resolved periodically, so a rotated, archived or deleted credential takes effect in sessions already under way.

**Injection changes.** Environment variable credentials have an `injection_location` object whose `header` and `body` booleans set where the secret is substituted in outbound requests. It is updatable on that credential type, as are secret values and `display_name` on any credential. Because updates merge per field, our admin tool sends only the field being changed, such as `{"injection_location": {"body": true}}`. Live sessions re-resolve as they do for a secret rotation and apply the new setting to subsequent outbound requests.